**Q: In our change tickets I've been writing the Claude Enterprise MCP tunnel release as "v1.0.0", since that's the version on our proxy. A colleague says that's wrong. Is it?**

Your colleague is right. A release of the MCP tunnel stack in Claude Enterprise goes by its Helm chart version, and `v1.0.0` is only the version of one component. Every release has three components, each with its own version and digest: the Helm chart, the proxy image and the tunnel client image.

Release 3.0.0, dated December 15, 2026, shows how the numbers differ. It paired chart `tunnel` `3.0.0` with proxy image `tunnel-gateway` `v1.0.0` and tunnel client image `tunnel-client` `v0.4.9`. Write "3.0.0" as the release in your tickets, and list the image versions separately if you want them recorded.